# Project-level activity for Claude Enterprise organizations

The Claude API offers an analytics endpoint, Get Chat Project Usage, that reports how much each chat project in an organization was used on a particular day. The request is `GET /v1/organizations/analytics/apps/chat/projects`. Results come back sorted by project ID and are paged with cursors. Only organizations on a Claude Enterprise plan can use it, and the API key must carry the `read:analytics` scope. The `anthropic-version` header may be sent but is not required.

```bash
curl 'https://api.anthropic.com/v1/organizations/analytics/apps/chat/projects?date=2026-03-10' \
    -H 'anthropic-version: 2026-10-21' \
    -H "Authorization: Bearer $ANTHROPIC_API_KEY"
```

The `date` parameter picks the day. It is a UTC date written YYYY-MM-DD, and the earliest accepted value is 2026-01-01. Numbers typically arrive with a 1-day lag, though the lag varies by query, and they may be revised by a few percent in the days that follow. Asking for a day that is too recent produces an error that names the latest day available.

Every entry in the `data` array is an `AnalyticsProjectActivity` object. It identifies the project by `project_id` (a tagged value such as `claude_proj_...`) and `project_name`. It measures activity with `message_count`, the messages sent in the project on the requested day, along with `distinct_user_count` and `distinct_conversation_count`. The conversation count is null on aggregated rows where a distinct count cannot be computed. The user count, when a date range is requested instead of one day, is recomputed exactly over that window and is never a sum of daily values.

Two fields describe where the project came from. `created_at` holds the creation time in RFC 3339 format, and `created_by` holds the creator's `id`, `email_address` and a `type` that is always `user`. A project deleted before attribution was recorded has null in both fields. `created_by` is also null when the creator's account no longer exists.